A departure from the practice-level playbook that holds for one matter and no other has its own place in the claude-for-legal regulatory-legal plugin's matter file:

```markdown
## Matter-specific overrides

- [e.g., "LoL cap: client requires 24 months, not house standard 12."]
- [e.g., "Governing law: must be English law, not Delaware."]
```

Around it are sections for Parties (client and counterparty), Matter type with a single line of rationale, Key facts in 2–5 sentences covering how the matter differs from the default playbook, Related matters, and Notes on confidentiality. Together they make up the body of the `matter.md` template in the matter-workspace skill.